**Q: Sorting project analytics keeps giving me 400s. What can I sort by, and which combinations are rejected?**

On Get Project Usage (`GET /v1/organizations/analytics/projects`, Claude API beta, Claude Enterprise plan, `read:analytics` key), `order_by` accepts `project_id` (the default), `attributed_list_price` and `estimated_overage_spend`. Check these rules:

- Any other value, such as `message_count`, returns 400.
- `attributed_list_price` and `estimated_overage_spend` can be used only with `starting_date`, the start of a date range.
- Sending `order_by=project_id`, or `order` without `order_by`, returns 400 if the request also has `group_by[]` or a filter on `rbac_group_id` or `user_id`.

This request follows those rules:

```bash
curl -G https://api.anthropic.com/v1/organizations/analytics/projects \
    -d 'starting_date=2026-03-01' \
    -d 'order_by=attributed_list_price' \
    -H 'anthropic-version: 2026-10-21' \
    -H "Authorization: Bearer $ANTHROPIC_API_KEY"
```